**What crypto does the MCP Inspector use for `secrets.json`, and can I just pick a passphrase I'll remember?**

Encryption is opt-in, so the file is plaintext until you supply a key. Once you do, the MCP Inspector encrypts it with AES-256-GCM. The passphrase is stretched by scrypt against a random salt, and that salt is regenerated on every write.

Generate the key instead of choosing one yourself, for example:

```bash
(umask 077 && openssl rand -base64 32 > ~/.config/mcp-inspector/secret-key)
```

Then set `MCP_INSPECTOR_SECRET_KEY_FILE`, the preferred variable, to that path. Store the key away from the secrets file, from backups of that file, and from any repository.